Plain text documents and custom content documents are two ways to pass RAG (retrieval-augmented generation) chunks to the Claude API's citations feature. Placing each chunk in a plain text document lets Claude cite specific sentences within it. Placing chunks in custom content documents stops any further chunking, and it is also the choice when you want to customize additional chunking yourself.